**The `jwks` field on a federation issuer**

`jwks` is the field, set when registering a Workload Identity Federation issuer on Claude Platform, that controls how Anthropic obtains the public keys for verifying that issuer's JWT signatures. Its `type` selects `discovery` (the default), `explicit_url` or `inline`. Each type has its own companion fields, and those of different types are mutually exclusive. `discovery` and `explicit_url` additionally accept `ca_cert_pem`, an optional string for an issuer that serves TLS from a private CA.